**Replaying conversations from logs fails on the signature**

*I rebuild Claude API requests from our application logs to reproduce bugs. The logger shortens long strings. Replays fail like this:*

```text
messages.{i}.content.{j}: Invalid `signature` in `thinking` block
```

The shortened string is the likely cause. This 400 error means the `signature` on a thinking block was cut short, changed, or sent empty, and a logger that clips values does the first of those. Keep a copy of the conversation that stores each signature whole, and replay from that copy.

If the original responses were streamed, check that path too. The signature comes through the `signature_delta` event, so build the message with the SDK's helper, which keeps that event in the final block.